A platform engineer runs a Ruby service that sends many streamed requests to Claude. She wants her dashboard to show how close the service is to its limits and how each HTTP call was answered. She assumed that streaming hid this information and considered putting a proxy in front of the calls.

No proxy is needed with the Anthropic Ruby SDK. The `MessageStream` returned by `client.messages.stream` exposes the HTTP side of the streaming request. `headers` returns the HTTP response headers, which give access to rate limit information, request IDs and other metadata. `status` returns the HTTP status code.

```ruby
stream = anthropic.messages.stream(
  max_tokens: 1024,
  messages: [{role: :user, content: "Say hello there!"}],
  model: :"claude-sonnet-5-6"
)

puts(stream.status)
puts(stream.headers.inspect)
```

Her service can pass both values from the stream object to the dashboard.